A newsletter's headline generator starts the model's reply with a few words of its own, caps reasoning tokens and raises randomness. All of it works on Claude Haiku 4.5 with Claude API version `2023-06-01`, and it fails with a 400 on Claude Haiku 5.5.

Claude Haiku 5.5 returns a 400 for each of these:

- `thinking: {type: "enabled", budget_tokens: N}`
- an assistant prefill, meaning the reply started by the developer
- a non-default `temperature` or `top_p`
- any `top_k`

On API version `2026-10-21`, any value of any of the three sampling parameters is rejected, defaults included. The developer removes the prefill, the budget and the sampling parameters.

Claude Haiku 4.5 accepts `budget_tokens` and prefill on every API version. It accepts the sampling parameters only on `2023-06-01`, so changing the API version alone would break the randomness setting there too.